Kofi spent an afternoon tailoring Claude's Finance plugin to his nonprofit's accounts and memo style. His two colleagues want the same setup, and he is dreading walking each of them through all of Claude's questions again.

He can send a file instead. A customize session, in which Claude rewrites a plugin's skills around a team's tools and standards, ends with a packaged `.plugin` file that can be passed around. Kofi sends it to his teammates, and each of them installs it from the plugins page in Claude by selecting `Add` › `Upload plugin`.

For a larger group, Kofi has two other ways to share. He can push the plugin folder to a GitHub repo set up as a marketplace, or hand the plugin to an admin to add for the organization.